A comic-book shop catalogs back issues with Claude Platform on AWS. Browsing AWS CloudTrail, its developer sees last week's webhook change but finds no trace of the cover scans uploaded the same afternoon, and suspects broken logging.

CloudTrail sorts the platform's operations into two classes, and only one is on from the start:

- **Management events, logged by default:** workspace, external key, telemetry destination, compliance, vault, webhook, and rate limit increase request operations.
- **Data events, logged only when configured:** inference, batch, file, skill, model, user profile, usage and cost report, and Claude Managed Agents operations other than vaults and webhooks.

The webhook change is a Management event, which explains its entry. The uploads are file operations and therefore Data events. To record them, the developer sets up data event logging explicitly in CloudTrail, which incurs additional CloudTrail charges.